**Managing MCP servers from a TypeScript Agent SDK session**

Checking on Model Context Protocol (MCP) servers is done with `mcpServerStatus()`, reconnecting one with `reconnectMcpServer(serverName)`, and enabling or disabling one with `toggleMcpServer(serverName, enabled)`. A `Record<string, McpServerConfig>` goes to `setMcpServers(servers)`, and a resource URI to `readMcpResource(serverName, uri)`. A per-server permission mode override of `'default'`, `'auto'` or `null` is set by `setMcpPermissionModeOverride(serverName, mode)`, whose result is `{ warning?: string }`. The TypeScript Agent SDK puts these methods on `Query`, the return value of `query()`.

```typescript
// q: Query
await q.toggleMcpServer("workspace", false);
const { warning } = await q.setMcpPermissionModeOverride("workspace", "auto");
```